As of September 1, 2026, eligible enterprises had a new Anthropic security offering they could ask to join, although its rollout was not due to begin until later in the fall of 2026. Anthropic made this known through an entry in the Claude changelog on that day. The offering is called Enterprise Frontier Safeguards, and Anthropic shortens the name to EFS.